**`~ManagedWrapper()` and `!ManagedWrapper()`**

`~ManagedWrapper()` is the destructor in the basic C++/CLI wrapper pattern of the Zoom plugin's UI Integration Guide for Zoom Video SDK Windows (Anthropic's knowledge-work-plugins repository), and it corresponds to `IDisposable.Dispose`. `!ManagedWrapper()` is the finalizer, the destructor's fallback. The destructor calls the finalizer and then sets the disposed flag. The finalizer deletes the native pointer if it is set and resets it to `nullptr`.

```cpp
ManagedWrapper::~ManagedWrapper() {
    this->!ManagedWrapper();  // Call finalizer
    m_disposed = true;
}

ManagedWrapper::!ManagedWrapper() {
    if (m_pNative) {
        delete m_pNative;
        m_pNative = nullptr;
    }
}
```